Because Claude runs longer tasks remotely once chat and Cowork are merged, a Team organization needs remote execution enabled before the merged experience can work. The organization setting that provides it is Cloud code execution and file creation, and the unified Claude experience (Chat and Cowork unified) depends on it. An owner can leave the Cowork and Cowork in the cloud settings off, since they aren't required. One group is excluded for now: the unified experience isn't yet available where zero data retention (ZDR) is in use.